The booking kiosk on an island ferry loses its link mid-crossing and sometimes reboots. Afterwards some agent requests hang forever and others issue a second ticket.

The kiosk talks to a Claude Managed Agents session with async tools, where a call can wait on the client while the session is `running`. The latest idle might not list it, so read the event history and track handled event IDs (Python):

```python
history = [e for e in client.beta.sessions.events.list(session.id) if e.processed_at]
for event in history:
    if event.id in seen:
        continue
    seen.add(event.id)
    handle_event(event)  # your own code
```

A reboot empties an in-memory `seen` set, and the history also lists calls that were already answered. Keep your own durable record and check it before starting any call. For a recorded call, send its result when you have it. If the work was lost, send an error result saying that the outcome is unknown.